`tres-rollup-review`, the rollup rule review skill in the TRES Finance plugin for Claude Code, includes an operational note on sentinel dates, the extreme values that stand for an open bound. If a rule has `startDate == "0001-01-01"` or `endDate == "9999-12-31"`, the skill tells Claude to omit that bound instead of passing it, because the sentinel may not parse. It regards unbounded dates as normal and preferred, so they are not reported as a finding.